**Computer use returning a 400 error on Claude Fable 5.2**

A 400 error on a computer use request to Claude Fable 5.2 follows from a `tools` entry of type `computer_20251124`, unless the platform is Amazon Bedrock. Bedrock accepts that earlier tool for both Claude Fable 5.2 and Claude Mythos 5.2, and an InvokeModel request body includes this field for it:

```json
{"anthropic_beta": ["computer-use-2025-11-24"]}
```

On other platforms, remove the beta header, leave out `name` and the display dimensions, and rework the agent loop for the replacement, which is the `computer_toolset_20260801` toolset.